Hidden talent can scale its potential "100 times more" when capable people are given agents, in the view of Rakuten's Yusuke Kaji. His reasoning, reported by Anthropic in July 2026, was that corporations today are designed to minimize the cost of communication, while the cost of new innovation can be minimized too. For his team, understanding the business problem had replaced coding ability as the limit on who builds agents. The example he named for such agents was Claude Code.